**Where Claude's cached prompt data lives and when it is deleted**

Deletion of a cached Claude prompt entry is prompt but not instant: it follows a minimum lifetime of either 5 minutes (the standard option) or 1 hour (the extended option). During that time the data sits only in memory, with nothing stored at rest. The data in question consists of cryptographic hashes of the cached content and its key-value representations, known as the KV cache, which the Claude API's prompt caching feature holds.